Suppose an agent in the Claude Managed Agents beta must run a CLI or call an API that is not an MCP server, and the call needs a secret. The first option is to store the secret in a vault as an `environment_variable` credential, whose value is substituted at egress. Where that approach doesn't fit, for instance when tools execute on a self-hosted sandbox in your own infrastructure, leave the secret on the host side and expose the call through a custom tool.